IP Author's tool list in the Claude marketplace goes beyond tools named for searches and patent applications. The patent search and analysis plugin also includes these three:

```
document_upload
document_status
bulk_download
```

They sit alongside tools such as `prior_art_search` and `application_filewrapper`. Among the plugin's stated capabilities is preparing downloadable research artifacts.